A new hire at a logistics company is setting up a laptop for C# work with Claude Code and sees two ways to install the language server. He asks which one to pick when he has no particular preference.

The README of csharp-lsp, the C# language server plugin for Claude Code in Anthropic's claude-plugins-official repository, marks one method as recommended. It is to install the csharp-ls language server as a global .NET tool:

```bash
dotnet tool install --global csharp-ls
```

The package name in the command is `csharp-ls`, which differs by one letter from the plugin's name, csharp-lsp. The other listed method uses Homebrew and is labeled for macOS. The plugin also requires .NET SDK 6.0 or later.